**Keeping API failures apart from bad answers in an eval**

A failed API call and a poor answer are different outcomes, and an eval for a Claude app should store them differently. If a failure is written as `grade: 0`, it looks the same as an output that the grader rejected. The check is to cause an API error on purpose before the full run and inspect the resulting row. A correctly wired runner marks that row as follows:

```
status: error
```